A computer science student is building his first Android app with live video, a small tool for study groups. He has code for setup, for getting a token, for connecting and for reacting to people arriving, but he isn't sure which runs first.

The partner-built Zoom plugin in Anthropic's `anthropics/knowledge-work-plugins` repository includes a Video SDK Android runbook that gives the lifecycle order:

1. Initialize the SDK client/context and register event listeners.
2. Generate or fetch the session token from the backend.
3. Join the session and establish media streams.
4. Handle participant, media and control events during the active session.

Listeners, the code that receives session events, are registered in the first step, before the token is fetched and before the join. The order is worth checking because the same runbook names a listener binding or order issue as one cause of stuck media state.